`BASH_MAX_OUTPUT_LENGTH` controls the maximum number of characters of bash output that Claude Code reads back into a command's result. The default is 30000 characters, and the value can go no higher than 150000. If the `bashOutputMaxChars` setting is set, Claude Code ignores this environment variable.

```bash
export BASH_MAX_OUTPUT_LENGTH="150000"
claude
```